LangSmith is an agent engineering platform, and Braintrust is an active observability platform for agents. Each is a partner destination for OpenTelemetry traces from the Claude API and the Anthropic SDK, which trace Messages API requests, tool uses and Managed Agents sessions. They belong to the 19 partners that Anthropic names as examples of platforms accepting the OpenTelemetry Protocol (OTLP).